Sort an agent's tasks by what each one cost on the Claude API, and a handful may stand far above the others. In one WideSearch run that Anthropic measured, the top two of 20 problems consumed 43% of total spend, while the cheapest half consumed 10%. This concentration does not depend on anything failing. A model choice based on the typical task therefore misses where the budget goes. The recommended practice is to price the tail: test each candidate Claude model on the hardest tenth of the workload.